**Q: "orphaned tool_result in conversation history" in Claude Code on Opus 4.8. Ran /rewind like it said. Still broken. Now what?**

Update first. Claude Code versions before v2.1.156 can trigger this tool use or thinking block mismatch error during normal tool use, and in that situation `/rewind` doesn't clear it. So on Opus 4.7 or Opus 4.8, the first step is:

```bash
claude update
```

The general recovery for this error is to run `/rewind`, or press Esc twice, which steps the conversation back to a checkpoint. Pick a checkpoint from before the corrupted turn and continue from there. The same steps cover related wordings, such as `duplicate tool_use ID in conversation history` and `thinking blocks ... cannot be modified`.